An empty heading on a plant report does not tell the reader whether nothing happened or the data could not be read. "We could not read the quality library" means something different from "no open corrective actions in this window," and a blank conveys neither. Claude for Manufacturing command-center pages therefore state it outright when a section has no data. The plugin calls this rule "absent is not zero" and keeps it in `absent-is-not-zero.md`.